Dataiku Headless does more than let an agent inspect what exists in Dataiku. Its listing in the Claude plugin marketplace says that the connected agent can also "drive Dataiku Cobuild to build project-level assets". In this arrangement the agent directs Dataiku Cobuild, and the assets that result are at the level of a project.